**Q: I have `keybindingFlavor` in my Claude Code settings, and changing it does nothing to the word-editing shortcuts. Have I got the value wrong?**

The value isn't the problem. `keybindingFlavor` is deprecated in Claude Code and has no effect, so nothing you assign to it changes the shortcuts. The word-editing shortcuts always follow readline conventions.

Moving the key won't help either. It can still appear in any settings file, whether user (`~/.claude/settings.json`), project (`.claude/settings.json`), local (`.claude/settings.local.json`), or managed, but it does nothing in any of them.